To print the IDs of the batches submitted to Claude's Message Batches API, which handles Messages API requests asynchronously, a Go program walks an iterator that does its own paging. Each pass of the `for` loop advances with `Next()` and reads one batch through `Current()`.

```go
iter := client.Messages.Batches.ListAutoPaging(ctx, anthropic.MessageBatchListParams{Limit: anthropic.Int(20)})
for iter.Next() {
    fmt.Println(iter.Current().ID)
}
if err := iter.Err(); err != nil {
    log.Fatal(err)
}
```

That iterator comes from the Go SDK's `ListAutoPaging` method on `client.Messages.Batches`, called with a `MessageBatchListParams` struct.